Marisol runs a four-lawyer legal department at a mid-sized manufacturer. On a single day her team might negotiate a supply contract, answer an employment question and track a new regulation, and she wonders whether any ready-made AI starting point covers that spread.

Anthropic's GitHub repository anthropics/claude-for-legal, called Claude for Legal, is built for this range. It collects reference agents, skills and data connectors for the legal workflows its authors say they see most: in-house commercial, privacy, product, corporate, employment, litigation, regulatory, AI governance and IP. It also covers the learning side of the practice, meaning law school clinics and students. Marisol's contract, employment and regulatory work each fall within a listed area. The README cautions that every output is a draft for attorney review and is not legal advice.